Jun knows that his architecture firm has dozens of Plugins in its Claude Enterprise organization, yet his first request brings back just 20 of them.

That number is the default page size of List Plugins (`GET /v1/organizations/plugins`) in the Claude API. The `limit` query parameter sets how many items a page returns. It defaults to `20` and ranges from `1` to `100`, so Jun can ask for the largest page:

```bash
curl 'https://api.anthropic.com/v1/organizations/plugins?limit=100' \
    -H 'anthropic-version: 2026-10-21' \
    -H "Authorization: Bearer $ANTHROPIC_API_KEY"
```

A page may still hold fewer than `limit` Plugins, so a complete list also requires passing the response's `next_page` token as `page` until that token is null. The Plugins API is for Claude Enterprise only; it excludes Claude Platform (Claude Console) organizations and organizations with HIPAA readiness enabled.